# Questions about runs that count, and runs that do not, in the Security posture check

The daily Security posture check lines up attestation activities stored in a SIEM from the Compliance API Activity Feed against the Security posture endpoint's current results. These questions concern row 10 of its decision table: the response shows an `attestation`, but the store holds no activity for the control or only activities older than `attested_at`.

**Should a placeholder go in the same store as real activities?**
No. A placeholder substitutes for whatever one of the two sources is missing, and you keep it apart from stored activities.

**Is a row 10 placeholder written once and left alone?**
It changes over time. Every run that shows the attestation refreshes the placeholder's `status` and `state`. If an activity arrives with a `created_at` equal to the placeholder's `attested_at`, that activity takes the placeholder's place.

**The attestation was absent yesterday. Do I resolve the placeholder?**
Not yet. It takes two consecutive runs without the attestation. A run that failed to read the organization, or that shows `not_evaluated`, is ignored: it adds nothing to the count and does not reset it.

**Does a resolution need a person?**
Flag it for review, with three exceptions: a newer stored activity explains it, an unresolved row 10 mismatch for the same control explains it, or both runs show `descriptive`.

**Will the check catch every missing activity?**
It has a blind spot. If the response leaves out an attestation on an automatic control, the check cannot discover that its activity is missing. Either the response gives no hint of the attestation, or it shows only the `status` `failed`, which looks the same as the status the automatic check gives.